Picking a scope for a Claude Enterprise key starts with what the tool will do to the IP allowlist through the Admin API (beta). Viewing the ranges and nothing more takes `read:ip_allowlist`. Viewing them as well as other data about the organization takes `read:org_audit`. Replacing the list is allowed by `write:ip_allowlist` alone, and that scope covers reads too. The scope goes on an Enterprise Admin API key.